# Reviewer comments on a draft cost-tuning report

The draft cites Anthropic's measurements of Claude agents. Four of its conclusions need revision.

**1. "A 128,000 cap hurts Claude Opus 5.5."** `max_tokens` limits one response. On Anthropic's internal repository-task benchmark at default effort, Claude Opus 5.5 solved 75.6% at 64,000 ($5.38 USD per solved task, list prices) and 68.9% at 128,000 ($5.94 USD). Neither cap ended a single attempt, so the cap cannot account for the gap, and each figure is one run. The real cap effect appears at 16,384, where 25% of attempts were cut off and 57.6% were solved.

**2. "Long turns are rare, so 16,384 is safe."** For Claude Fable 5.2 on the same benchmark, just 1.7% of turns exceeded 16,384 tokens under a higher cap. One such turn ends the entire attempt, however, and that cap ended 85% of attempts, leaving 20.3% solved at $27.96 USD each. At 64,000 it ended 2% (77.4% solved, $24.42 USD), and at 128,000 none (78.2%, $24.52 USD).

**3. "Detailed memos improve triage."** The bug-report triage test, run on an earlier model with three runs per format and identical tools, scored 78% to 85% correct across all formats, which is within run-to-run noise. Only cost separated them clearly: $0.49 USD per run for one line, $0.57 USD for two, and $1.40 USD for a six-section memo.

**4. "Escalating effort on failures raises quality."** Running cheaply first and repeating failures at higher effort did edge up the pass rate for Claude Opus 5.5 on a SWE-bench Pro subset, but mostly because failures got another attempt. A `high` run with its failures repeated at `high` scored about the same for more money. Present the policy as a saving.